**`GET /v1/models` in Claude Desktop on 3P**

`GET /v1/models` is the optional gateway endpoint that Claude Desktop on third-party (3P) uses for model discovery. In this setup, the inference provider is an LLM gateway that you host, such as LiteLLM, Portkey, or an in-house proxy. When the `inferenceModels` configuration key is unset, the app calls the endpoint and fills its model picker from the response. The picker doesn't show everything that the gateway returns: only models whose IDs are recognizably Claude appear in it.